**How-to: get chunk-level citations from the Claude API in Python**

Suppose a recipe app stores each cooking step as a separate string and wants every answer to point to the step behind it. Claude's citations feature returns the exact passages that support each claim, and a custom content document makes each text block you supply one citable chunk.

1. Build on the Messages API. Citations are not available in Claude Managed Agents, so the call belongs in a Messages request. On the first-party Claude API, citations in the Messages API have the status Available for all models.
2. Keep whichever model the app already uses. Every Claude model supports citations, so the feature places no constraint on the choice. This example uses `claude-opus-5-6`.
3. Send the steps with citations enabled, using the Anthropic Python SDK:

```python
import anthropic

client = anthropic.Anthropic()

response = client.messages.create(
    model="claude-opus-5-6",
    max_tokens=1024,
    messages=[
        {
            "role": "user",
            "content": [
                {
                    "type": "document",
                    "source": {
                        "type": "content",
                        "content": [
                            {"type": "text", "text": "Boil the pasta for nine minutes."},
                            {"type": "text", "text": "Drain it and add the sauce."},
                        ],
                    },
                    "title": "Pasta steps",
                    "citations": {"enabled": True},
                },
                {"type": "text", "text": "How long does the pasta boil?"},
            ],
        }
    ],
)
print(response)
```

4. Read the `citations` list on the response's cited text blocks. Citations of a custom content document have the type `content_block_location`, with a 0-indexed `start_block_index` and an exclusive `end_block_index`.
5. If you record the integration's data handling terms, note the endpoint. Citations are eligible for HIPAA readiness and for zero data retention, with restrictions on the latter for Covered Models, and `/v1/messages` is the one endpoint listed for that eligibility.